**Three Families of AI Leverage Points Compared**

For every portfolio company it scans, the `ai-readiness` skill in the private-equity plugin of Anthropic's anthropics/financial-services repository has Claude name the top 2-3 leverage points, the spots in cost structure and operations that AI could address. The skill groups the patterns to look for into three families.

| Family | Skill's note | Patterns |
|---|---|---|
| Back office | Usually fastest to pilot | Invoice processing, AP/AR matching, expense categorization; contract abstraction (vendor agreements, leases, customer MSAs); month-end close (reconciliations, flux commentary, lender reporting first drafts) |
| Revenue / front office | RFP and proposal drafts are a big lever if revenue is project-based | RFP and proposal first drafts; sales call summaries and CRM hygiene; customer support ticket triage and first-response drafting; quoting for configured or complex products |
| Operations | Sector-dependent | SOP and quality documentation generation; scheduling and dispatch (field services, logistics); code generation and review (software portfolio companies) |

The families differ in what qualifies them. Back-office work carries a note about speed, with the hedge "usually". In the revenue family, one pattern has a condition tied to how the company earns its revenue. Operations patterns turn on the sector, so dispatch is linked to field services and logistics while code review is linked to software businesses.

Whatever the family, each leverage point is recorded the same way, in one line with three items: what it replaces, the FTE-hours (full-time-equivalent hours) saved per week, and whether it can be bought off the shelf or needs a light build. For the hours figure, the skill tells Claude to assume savings of 30-50%, not 100%.